A company gateway that sits behind its own sign-in expects access tokens, and a Rust application calling Claude through it has to supply two things: the gateway's address and a way to obtain a token. The beta Anthropic Rust SDK takes both on its client builder. Start from `ClientBuilder::from_env()`, add `.base_url("https://gateway.example.com")`, add `.credentials(async move || { ... })` with token-fetching code in the body, and finish with `.build()?`. The value that the async function produces is an `AccessToken`, imported from `anthropic::credentials`.